**I think I'm supposed to put latency in seconds and my own model's rates somewhere in the hill-climb config, but I can't work out the shape. Can someone show me?**

Both go in `_state.json`, the state file of the `/claude-api hillclimb` loop that improves a Claude app against an eval. Performance measures are listed under `perf_fields`, each with three keys: `id`, `label` and `unit`. Rates go under `prices`, an object keyed by model name whose value gives the input rate as `in` and the output rate as `out`.

```json
{ "perf_fields": [
    {"id": "latency_s", "label": "Latency", "unit": "s"},
    {"id": "cost_usd",  "label": "Cost",    "unit": "$"}
  ],
  "prices": { "my-custom-model": {"in": 2.0, "out": 8.0} } }
```

Neither key is required. `perf_fields` exists to override what the report would otherwise infer from the data.